Where does a customer's traffic show up after you retire their API key? It appears in your Claude Console, counted against the customer's user profile. With Linked billing (a Claude Platform OAuth beta feature) and `bill_to: "user_profile"`, each request raises the profile's request count and contributes zero to your cost. The figures refresh about once an hour, and a request can take a few hours to appear. Look on the User profiles page, under **Requests** and **Your spend**.